# Review Notes: Model Names in a Claude API Configuration

A team's configuration assigns a Claude model to each job, and all jobs call the Claude API directly.

```text
summaries:  claude-sonnet-4-5-20250929
tagging:    claude-3-5-haiku-20241022
routing:    claude-haiku-4-5-20251001
```

**`summaries` must change.** Claude Sonnet 4.5 was deprecated on September 30, 2026 and retired on November 30, 2026, so its requests fail on Anthropic-operated platforms. Its recommended replacement is `claude-sonnet-5-6`, with retirement not sooner than December 21, 2027. Other active Sonnet options are `claude-sonnet-5-5` (not sooner than September 28, 2027), `claude-sonnet-5` (June 30, 2027), and `claude-sonnet-4-6` (February 17, 2027). Older Claude 4 names are no fallback: `claude-sonnet-4-20250514` and `claude-opus-4-20250514` were deprecated April 14, 2026 and retired June 15, 2026, and `claude-opus-4-1-20250805` was deprecated June 5, 2026 and retired August 5, 2026.

**`tagging` must change.** `claude-3-5-haiku-20241022`, deprecated December 19, 2025, was retired on February 19, 2026, the same day as `claude-3-7-sonnet-20250219` (deprecated October 28, 2025). `claude-3-haiku-20240307` is gone as well, deprecated February 19, 2026 and retired April 20, 2026. Pick an active model instead.

**`routing` is valid.** `claude-haiku-4-5-20251001` is active, meaning fully supported, with a tentative retirement not sooner than October 15, 2026. The other active Haiku model, `claude-haiku-5-5`, is listed as not sooner than October 7, 2027.

**Process comment.** Two entries outlived their models. In future, move all usage to the recommended replacement or another active model promptly after deprecation, and test the application on it thoroughly, well before the retirement date.